**Support bot should cite only our docs section. Which domain list do I want?**

*Using Claude's web search tool on the Messages API. I see two domain options and keep mixing them up.*

You want `allowed_domains`, which includes results only from the entries you list. Its counterpart, `blocked_domains`, never includes results from the entries you list, which suits shutting out particular sites. Pick one: a request with both gets a 400 error.

Write each entry as a bare domain without a scheme, so no `https://`. A path is optional, which lets you point at one section of a site:

```json
{
  "type": "web_search_20250305",
  "name": "web_search",
  "allowed_domains": ["example.com/blog"]
}
```